`flush=True` and timeouts are the subjects of two best practices for Claude API streaming with the Python SDK. The first is to always flush printed output, so that tokens show immediately. The second is to set timeouts that are appropriate for the application. The loop below, with `client` as the SDK client, flushes on every print.

```python
with client.messages.stream(
    model="claude-opus-5-6",
    max_tokens=64000,
    messages=[{"role": "user", "content": "Write a story"}]
) as stream:
    for text in stream.text_stream:
        print(text, end="", flush=True)
```